**Q: "Inference provider" keeps coming up in our self-hosted Claude Managed Agents setup. What is it, and does it change who processes our model calls?**

The inference provider is the service that answers the server's model calls. By default it is the Claude API, and you can configure a different one.

Your choice decides where the server connects. A direct connection from the server to Anthropic exists only when the provider is the Claude API. Microsoft Foundry is the case to watch: the server's connection goes to Microsoft Foundry, yet Anthropic still operates the model and processes the calls. Selecting Microsoft Foundry therefore changes the network destination without removing Anthropic from the processing.